**Tenable Hexa AI capacity: can I start with a single 1M-token pack?**

No. Tenable Hexa AI capacity starts at 10M tokens a month, so a single 1M-token pack is below the starting level. The 1M-token pack is the increment in which capacity is added. The product's Claude Marketplace listing puts it this way under the heading "Buy only what you need": "Add Tenable Hexa AI capacity in 1M-token packs, starting at 10M tokens a month." Hexa AI is the Claude-powered agentic AI engine of the Tenable One Exposure Management Platform.